Greenhouse irrigation is the job of an agent at a commercial plant nursery, and one of its in-house tools opens the main water valves. The grower wants that action gated, so the developer plans to put the valve code in the same container where the agent runs shell commands.

With self-hosted sandboxes in Claude Managed Agents (beta, header `managed-agents-2026-04-01`), that placement undercuts the gate. A permission policy is the setting that decides whether the model's call to a tool goes ahead, and that decision is all it covers. Other code on the worker's host, including the agent's `bash` commands, can still get to the custom tool's code or credentials directly.

Any custom tool that needs the `always_ask` or `auto` policy should be served from a process the sandbox can't reach. The developer moves the valve tool into a separate process outside the sandbox's reach and keeps the policy on it.